Adding "±15%" to an hours estimate looks like a statement of uncertainty, but if nobody measured that band it is only a made-up figure. A routing with no recorded actuals is therefore shown as a single point marked "no spread available", with no padding by percentage. The ban on unmeasured percentage bands belongs to the hours ladder of quote-build, the quoting skill in the Claude for Manufacturing plugin, which calls such a band an invented number with a plus-minus sign.